**When Claude Tag wants to run a command, will it ask me to approve it in the Slack thread, like the permission prompts in my terminal?**

Approval works differently from Claude Code in the terminal. Claude Tag sessions run in auto mode, in which Claude's permission checker reviews each action and can stop it. You don't approve prompts in the moment. An admin pre-approves routine actions ahead of time with auto mode allow rules, which take the place of that live approval. If the checker stops a routine action that your channel's sessions should be able to take, ask an admin about covering it with an auto mode allow rule.